**I'm new to using Claude for client prep, and my meetings always go better when I have a visual to talk through. Does the Capital Group plugin give me charts I can actually keep, or do they just show up in the chat?**

You can keep them. The Capital Group plugin for Claude lets you both view and download Capital Group's client-ready charts. Capital Group's listing in the Claude Marketplace presents these charts as support for your storytelling, and as a way to help clients make better investment decisions; that framing is the listing's own description of their purpose. To use the plugin, you need a Capital Group Capital Ideas Pro account.